Developers used to setting a manual thinking budget with `budget_tokens` are working with extended thinking, a mode found on earlier Claude models. Claude Fable 5.1 handles it differently: the model chooses how much thinking to do, guided by the `effort` parameter, which is `high` by default on the Claude API. This behavior is always on and is the model's only thinking mode. Its name is adaptive thinking.